To save money on simple questions, a fitness-coaching app hands a chat that has run entirely on Claude Fable 5.2 to Claude Opus 5.5. The same request shortens the member's long first message. The developer had set `prefix_mismatch_behavior` to `"error"` to catch such rewrites, yet the request returns 200 and lists only `model_binding_mismatch`.

Preserved thinking on the Claude API runs two checks in a fixed order. The model check asks whether the current model reads blocks from the model that produced them. The prefix check, which looks for changes to earlier content, comes second. Claude Opus 5.5 does not read Claude Fable 5.2's `thinking` blocks, so they are dropped at the first check and never prefix-judged, even in `"error"` mode.

The shortened message is still an edit, and it will surface when the chat returns to Claude Fable 5.2.